**I'm on Claude's Free plan. Connectors are only for paying users, right?**

That isn't the case. Every Claude plan, Free included, has access to the Connectors Directory, where you browse connectors. A connector gives Claude access to your tools and data in services such as Google Drive, GitHub, Slack, or Microsoft 365. On top of the directory, a Free plan can add one custom connector. The limit of one applies to custom connectors on the Free plan, so if you have two candidates, choose the one you need more. To see how the plans compare, go to https://claude.com/pricing.